**Browser sign-in for a Claude Platform on AWS connection in Claude Desktop**

To have Claude Desktop on 3P authenticate people through IAM Identity Center, open **Developer > Configure Third-Party Inference…** and choose **Claude Platform on AWS** as the **Inference provider**. Complete the connection fields and enter one model or more under **Models**, because this method requires listing them yourself. **Test connection** opens a browser for signing in. **Apply Changes** and **Save & Restart** follow, and **Sign in with AWS** answers any further sign-in prompt. This flow, known as AWS sign-in, requires **Credential kind** to be **Interactive sign-in**.